**Can I bring an existing Console agent under `ant apply`?**

*My plan: write a file with the same settings, apply it, and let the CLI match them up.*

That would give you a duplicate. `ant apply`, the `ant` CLI command that syncs Claude API resources from files, manages only what its lockfile, `claude-lock.json`, lists. It has no way to adopt something made in the Claude Console or with `ant beta:agents create`, so a file describing an existing agent creates a second one.

For a Console agent, download it with **Export as code** instead. That download ships with its own `claude-lock.json`, so applying it updates the resources you built in the Console.